**Building a raw JSON schema in Rust**

*Rust SDK for Claude. Inline JSON schema. How?*

Write the schema with the `json!` macro from `serde_json` and hand it to `JsonOutputFormat::new()`. That value goes into an `OutputConfig`, which you attach through `.output_config()` on `MessageCreateParams::builder()`. This uses structured outputs, the feature that holds Claude's response to your schema.

```rust
let format = JsonOutputFormat::new(json!({
    "type": "object",
    "properties": { "name": { "type": "string" } },
    "required": ["name"],
    "additionalProperties": false,
}));

let question = MessageParam::user("Extract the name: John Smith wants a demo.");
let params = MessageCreateParams::builder()
    .model(Model::ClaudeOpus5_6)
    .max_tokens(1024)
    .messages([question])
    .output_config(OutputConfig::new().format(format))
    .build();
```

Keep `"additionalProperties": false` on every object, nested ones included, and take out unsupported schema features because they cause a 400 error.